**I accepted the MCP Registry terms when I first started using it. I assumed that version binds me until I click "agree" on a new one. Correct?**

That isn't how it works. The Official MCP Registry Terms of Service can be modified in whole or in part, for instance to reflect changes in the law or in the Model Context Protocol. Notice of a modification is posted on the website or a successor location.

Acceptance comes through conduct: if you keep accessing or using the Registry, that counts as accepting the modified terms. Should you disagree with a change, the course the terms set out is to stop accessing and using the Registry.